**Workspace Members resource (Claude API)**

Workspace Members is a resource in the organization part of the Claude API. It has five operations: List Workspace Members, Create Workspace Member, Get Workspace Member, Update Workspace Member and Delete Workspace Member. Every one of them sits under the same base path, in which `{workspace_id}` is a placeholder for the ID of the workspace:

```
/v1/organizations/workspaces/{workspace_id}/members
```

List and Create call that path directly. Get, Update and Delete extend it with `/{user_id}`, a placeholder for the ID of the user in question.